**We host a Claude Code plugin marketplace behind short-lived tokens. How do I get a token into the fetch, and does it run commands behind users' backs?**

Configure `headersHelper`. Claude Code 2.1.238 (August 20, 2026) let you set it on a url marketplace or on a catalog entry, where it runs a command that mints HTTP headers, such as a short-lived token. Those headers are used for catalog fetches and same-origin archive fetches.

A catalog entry's helper does not run silently. It runs only when someone installs or updates that plugin, and only after its command has been shown. On the command line, `claude plugin install` and `claude plugin update` ask `[y/N]`, and passing `-y` skips that question.